An invalid tool call on the Claude API is an attempted tool use that doesn't meet the tool's requirements, for example one that omits required parameters. The usual cause is that Claude didn't have enough information to use the tool correctly. While you are still developing, the best response is to make the `description` values in your tool definitions more detailed and send the request again.